**Q: Simplest Python function to let Claude look up the current time?**

Write a tool function, a plain Python function that Claude can call when it needs extra information. This version comes from the Claude Academy course on Claude with Google Cloud's Vertex AI:

```python
from datetime import datetime

def get_current_datetime(date_format="%Y-%m-%d %H:%M:%S"):
    if not date_format:
        raise ValueError("date_format cannot be empty")
    return datetime.now().strftime(date_format)
```

The `date_format` parameter is a format string that controls how the date appears, and it defaults to `"%Y-%m-%d %H:%M:%S"`. An empty format raises a `ValueError` with a clear message. Any other value is passed to `strftime` on the result of `datetime.now()`. To make the function available to Claude, you still need a JSON schema that describes it and integration into your chat system.